On a whiteboard, the developer of a birdsong field-guide app has written a policy: "Tokens signed by our cluster, coming from the description writer, get to call Claude as the guide bot." She wants to turn that sentence into real configuration.

Workload Identity Federation, which lets workloads reach the Claude API with tokens from their own identity provider, maps that sentence onto three Claude Console resources:

| Part of the policy | Resource | ID |
|---|---|---|
| Who signs the JWTs (the cluster) | Federation issuer | `fdis_...` |
| What the JWT's claims must look like (the description writer) | Federation rule | `fdrl_...` |
| Who the resulting token acts as (the guide bot) | Service account | `svac_...` |

All three must be configured before any workload can federate; two out of three is not enough. Setting up federation requires the admin role in the Anthropic organization.